**The description field** of a skill in Claude explains when the skill should be used, and it is one of the things to check if Claude isn't using that skill. Confirm that the description states this clearly. Also verify that the skill is toggled on in your skills list and that its instructions are clear and well-structured. A more explicit request can help, such as "Use my brand guidelines skill to create a presentation."